A partner supervising three young lawyers had a rule: no answer goes to a client unless she can see where it came from. When one of them proposed using an AI agent for Japanese legal research, she asked whether its answers would show their basis.

The agent in question was Legal Brain Agent, a Claude marketplace plugin from Bengo4.com. Its listing states that "All outputs include citations and are grounded in highly reliable sources," and says this delivers substantiated answers that are practical for real-world legal work. The Japanese text goes as far as saying the answers can be used as they are in practice. These are the listing's claims. For the partner, the relevant point was the citations: each output is said to name its sources, which gives her something to check.